Sorting by last update and filtering by project cannot be had in the same Compliance API chat list request for a Claude Enterprise organization. Update ordering (`order_by=updated_at`) is offered only when the query is organization-wide, meaning it names no users and includes all chats the key covers; that default form has neither `project_ids[]` nor backward paging with `before_id`. Project filtering and paging in both directions (`after_id`, `before_id`) arrive only when the query names between 1 and 10 users, and the order is then fixed to `created_at`. The List chats parameter that selects this second form is `user_ids[]`.